`Cd(~/code/*)`, `Cd(~/code/**)` and `Cd(**/node_modules)` show how Claude Code matches targets of the `/cd` command, which moves the session to another directory. The first matches `~/code/app` but neither `~/code/app/src` nor `~/code`. The second matches `~/code` and any directory under it, and nothing outside `~/code`. The third matches any `node_modules` directory at any depth under the current directory, but not `node_modules/pkg`.